An operations lead turned off **Auto mode** across her team's Claude Desktop on third-party (3P) installs. She assumes that Claude's clicks on websites now always get checked by something or someone. Then she watches a colleague's session fill in a form with no pause at all.

The colleague was using bypass permissions mode. Where Auto mode is available, its safety classifier reviews actions in the built-in browser, such as clicks, drags, and typing on a site, and can block them. In bypass permissions mode in version 20.24353.0 or later, those actions run without a review. The app doesn't ask for the user's approval in place of the review, even where Auto mode is turned off. Earlier versions stop reviewing these actions when Claude Code's built-in safety check ends.

To remove bypass permissions mode, she sets `disableBypassPermissionsMode` to `true`.